**Shell commands in our Claude Desktop Code sessions die with a `bwrap` error in a cloud dev workspace. Claude for Government. Fix?**

The sandbox can fail to start in container-based Linux environments. On the Config page, in the **Claude Code** section under **Advanced settings**, set **Shell command sandbox** to **Off** at the level covering the affected members, such as a directory group. It reaches Code sessions where your organization's Claude Code settings do.

The effect is wide. **Off** follows those members to every device they use and into their Claude Code command-line tool sessions. Their commands then run unsandboxed under the user's chosen permission mode, and **Allowed network hosts** and **Allowed workspace folders** stop confining what they reach or change.